**How the Claude Code engine gets onto a host for Claude Desktop SSH sessions**

When devices use Claude Desktop's regular installer, the engine for an SSH remote session arrives in one of two ways. The host downloads it where that's possible, and otherwise the device downloads it and uploads it to the host. Devices on the regular installer must be able to reach the download address, `downloads.claude.ai`. The offline installer removes that need only for hosts running Linux on x64 or arm64, so devices that connect to any other kind of host require `downloads.claude.ai` too.